SDK tracing for OpenTelemetry on Claude Platform is documented at `https://platform.claude.com/docs/en/manage-claude/opentelemetry/sdk.md`. Getting it running takes an install command, which is specific to the programming language, and tracer provider setup. Configuration comes in two forms, SDK options and environment variables. Look up the install command for your own language on that page.